**Our plant layout is a DWG file and it shows the ground floor plus a mezzanine. I assume I can just upload it to Claude for Manufacturing for the floor view?**

Two things stand in the way. The floor view in the plugin's daily-production-report skill, a schematic of the floor with each machine's figures on it, accepts no DWG or other CAD input. The skill tells Claude to say so and ask for a PDF or image export instead.

The second limit is one floor per layout. A drawing that shows several floors or a mezzanine is set up one floor at a time, starting with the main floor, and only the main floor is supported. Export the main floor as a PDF or image and attach that.